v1.0 tokens from Microsoft Entra ID can be used with Workload Identity Federation, which exchanges an Entra token for a short-lived Claude API access token, but four settings differ from a v2.0 setup. The issuer is `https://sts.windows.net/<TENANT_ID>/`. The **Token issuer** choice in the Claude Console's **Connect workload** wizard is **v1 (sts.windows.net)**. The `aud` claim is the identifier URI passed as `resource`. The caller's client ID sits in `appid` instead of `azp`. Values of `oid`, `sub` and `tid` match across both versions, so everything else in the configuration carries over.